A climbing gym's community coordinator has one video of a competition and one announcement post. He needs the video in a shape that suits short-form viewing, and he needs versions of the post for three different networks.

Both jobs appear on the Claude marketplace listing for the Adobe for Creativity plugin, which says that users can adapt assets for different platforms. The first use is resizing videos, and the suggested prompt is "Resize this video for YouTube shorts." The second is creating social variations, meaning versions of one post for several networks, and the suggested prompt is "Create social variations of this post for Instagram, LinkedIn, and TikTok."

Each prompt names the destination platform directly. The plugin itself brings together Adobe Creative Cloud tools for images, vectors, design, and video.